After a weekend outage of the endpoint that serves his company's signing keys, Luca notices that Anthropic does not seem to be requesting the keys anymore. As the site reliability engineer, he wants to know whether the fetching stopped on purpose.

The `jwks_polling_disabled_at` attribute tells him. It belongs to the `anthropic_federation_issuer` data source in the public-beta Anthropic Terraform provider, which describes a registered external OIDC identity provider. If this String is set, Anthropic's JWKS poller, which fetches the issuer's JSON Web Key Set, has paused polling for that issuer after repeated fetch failures.

```hcl
data "anthropic_federation_issuer" "main" {
  federation_issuer_id = var.federation_issuer_id
}

output "polling_paused_at" {
  value = data.anthropic_federation_issuer.main.jwks_polling_disabled_at
}
```

The attribute is read-only. Polling is re-enabled through the issuer update endpoint once the upstream JWKS endpoint is fixed.